**`skill_id` path parameter of Get Skill**

`skill_id` is the only path parameter of the Claude API's Get Skill endpoint, `GET /v1/skills/{skill_id}`. Its type is string, and its value is the unique identifier of the skill being retrieved. The format and length of skill IDs may change over time, so an ID seen today, such as `skill_01JAbcdefghijklmnopqrstuvw`, is an example and does not fix the shape of future IDs.